"When a trainee presses the join button in our simulator, what does that request pass through before it reaches Zoom?" A project manager at a company that builds safety-training simulations in Unreal has to answer this for a client and wants the steps in the right order.

The Zoom plugin for Claude, a partner-built plugin in the anthropics/knowledge-work-plugins repository, has a reference flow for a Zoom Meeting SDK integration in Unreal that gives the order:

```text
Unreal Gameplay/UI -> Unreal Wrapper -> Meeting SDK Core -> Zoom services
```

The call starts in Unreal Gameplay/UI, where the button sits. It goes next to the Unreal Wrapper, the layer that adapts methods for Blueprint and C++. From the wrapper it passes to the Meeting SDK Core, which sets the native behavior baseline, and from the core it goes to Zoom services. The manager can therefore describe two stages between the simulator's interface and Zoom.